**Q: How big should an MCP tool response be allowed to get, and what exactly do I measure?**

The mcp-builder skill's SDK v2 guide, in the anthropics/skills repository, recommends capping responses with a `CHARACTER_LIMIT` constant and calls 25,000 characters a good default. Its complete example declares it this way:

```typescript
const CHARACTER_LIMIT = 25_000;
```

Compare the limit against the length of the text that the tool sends, not against an intermediate value. The guide's reason is that pretty-printing adds characters and the page fields count as well. Those fields include `total`, `count`, `offset` and `has_more`, which the tool returns together with its items.